**Can a nightly bulk run be stitched together in rounds?**

For a university library, a developer writes abstracts for thousands of theses with `claude-sonnet-5-5` on Claude Models on Google Cloud (Google managed). His design has two rounds: one Google Cloud batch prediction job produces drafts, and a second job continues any draft that hit the length limit.

He expects Resumable Messages to link the rounds. In that beta (header `resumption-2026-10-08`), a stopped response can return a resumption token, and a later request sends it to continue the turn. Batch prediction jobs break the design at both ends. A request in the first job doesn't get a token, and a request in the second job can't send one, even a token obtained elsewhere.

Theses whose abstracts may need continuing should go through requests made outside a batch prediction job, both for the first request and for each resuming one.